To help users distinguish one connector from another, a third-party (3P) deployment of Claude Desktop can give each managed MCP server its own picture. The image must be PNG or JPEG, encoded as a base64 `data:` URI no longer than 4,096 characters. It goes in the optional `icon` field of a remote or local `managedMcpServers` entry, which Claude Desktop v3.1623.0 introduced on 2026-10-20.